**Workspace membership in the Anthropic Rust SDK**

The Anthropic Rust SDK manages who belongs to a workspace through two beta resources, both reached from `client.beta().organization().workspaces()`. The `members()` resource addresses a member by `{user_id}`, and the `service_accounts()` resource addresses one by `{service_account_id}`. Each has the same five methods, and awaiting a call returns the type named below.

Two methods work on the collection. For members, the collection path is `/v1/organizations/workspaces/{workspace_id}/members`. A `POST` there, sent by `add(MemberAddParams)`, returns a `BetaWorkspaceMember`, and a `GET`, sent by `list(MemberListParams)`, returns `Page<BetaWorkspaceMember>`. For service accounts, the collection path is `/v1/organizations/workspaces/{workspace_id}/service_accounts`. There `add(ServiceAccountAddParams)` sends `POST` and returns a `BetaServiceAccountWorkspaceMember`, while `list(ServiceAccountListParams)` sends `GET` and returns `Page<BetaServiceAccountWorkspaceMember>`.

The other three methods work on a single entry, whose ID is appended to the path. At `/v1/organizations/workspaces/{workspace_id}/members/{user_id}`, `retrieve(MemberRetrieveParams)` uses `GET`, `update(MemberUpdateParams)` uses `POST`, and `remove(MemberRemoveParams)` uses `DELETE`. The first two return `BetaWorkspaceMember`, and removal returns `MemberRemoveResponse`.

At `/v1/organizations/workspaces/{workspace_id}/service_accounts/{service_account_id}` the verbs repeat. `retrieve(ServiceAccountRetrieveParams)` is a `GET` and `update(ServiceAccountUpdateParams)` is a `POST`, each returning `BetaServiceAccountWorkspaceMember`. `remove(ServiceAccountRemoveParams)` is a `DELETE` that returns `ServiceAccountRemoveResponse`.

In both resources the method that puts someone into a workspace is named `add`, and the one that takes them out is named `remove`. Only `remove` returns a dedicated response type instead of the member type.